At a payroll software company, the Claude support logic lives in a Python function. The front-end team cannot call it from the browser, so one engineer has been pasting test questions into a terminal and sending the answers back over chat.

A simple API wrapper closes that gap. A framework such as Flask or FastAPI wraps the Python code into an HTTP service, which the web interface can then call. The service could accept the user input, such as "How do I correct last month's payslip?", and return the Assistant response in its entirety. Flask and FastAPI are examples, and either fits this role. The same service could also take on Server-Sent Events (SSE) for streaming from server to client, caching to reduce unnecessary API calls, and context retention. An API service of this kind is required for deploying Claude as a real-time support chatbot.